The list of calls to move is the third step of migrating Claude API calls out of a `limited` sandbox in Claude Managed Agents (beta). It has two kinds of entry: each call from the sandbox that uses another organization's key, and each call in the category "Calls that fail with a key from any organization". Both kinds go on the list even when they currently succeed.